A user who wants carrier counts at the level of a gene, information on pathogenic (disease-causing) variants, or the target genes on a curated gene panel can ask for each of these within Claude. All three capabilities appear on the Claude marketplace listing of a plugin backed by a dataset that the listing sizes at more than 500,000 exome-sequenced participants. That plugin is Helix GenoSphere.